**`managedMcpServers` in Code sessions**

`managedMcpServers` is a Claude Desktop on 3P (third-party) configuration key that makes the same managed MCP (Model Context Protocol) servers available in Code sessions, which run the embedded Claude Code engine. The app handles both the connection to each server and the authentication. A Code session sees only the resulting tool list. The key is always applied, so it takes effect on every Code session.